Leave the first install and its added hosts where they are after you bring up a replacement install to change a Claude Enterprise MCP tunnel's certificate option. Unless an early removal already took the first install away, moving those hosts and removing that install wait for one result. The replacement, called the second install, must pass the tool call test from the Helm or Docker Compose setup page.